**The `available_on_other_model` token and Message Batches**

An `available_on_other_model` token is a resumption token that a refusal on the Claude API's `/v1/messages` endpoint can return when Resumable Messages (beta header `resumption-2026-10-08`) is enabled. It is used for a retry on another model. The Message Batches API doesn't accept this token, so it can't go into a batch request. Send it to `/v1/messages`.